A wedding-planning service stores each couple's day-of timeline as a plain text file. When a venue moved the ceremony by an hour, the app's assistant listed the lines to adjust, and a coordinator retyped them one at a time, missing two. The developer wanted the assistant to make those corrections in the file itself.

Claude Platform's text editor tool fits this goal. Anthropic defines its schema, and it gives Claude hands-on access to view and modify text files, so Claude can debug, fix and improve code or other text documents instead of only suggesting changes. The developer includes this definition in a Messages API request to a supported model such as `claude-opus-5-6`:

```json
{
  "type": "text_editor_20250728",
  "name": "str_replace_based_edit_tool"
}
```

The tool is client-side, so the planning app's own code carries out each view or edit that Claude requests.